Domains, single sign-on, directory sync (SCIM) and related security settings can be handled for several Claude organizations by a single parent organization. The parent covers a company's Claude Enterprise and eligible Claude Platform organizations, and it takes this position once the company enrolls in centralized management. A company that enrolls has no way to reverse the step afterward.